The public library system's catalog server is reachable from Claude through a Kubernetes deployment that was installed with Helm and left at its default settings. The library's developer is adding a second copy that handles certificates differently and doesn't know how large it can be.

The arithmetic for an MCP tunnel in Claude Enterprise is short. All installs together may total at most three tunnel clients (pods and hosts), or one can be refused. A default Helm install has two tunnel clients, which leaves room for one more. Beside one default install, the second install that carries the new certificate option therefore uses a `gateway.replicaCount` of `1`.

If three tunnel clients already run, there is no free slot. In that case the developer lowers one install's count and applies the change first, and only then adds the second install.